# Design note: placing a gateway between Claude Code and Amazon Bedrock

**Requirement 1: leave streams untouched.** Any proxy or gateway between Claude Code and its model provider should forward streaming response bodies, along with their headers, exactly as received. An intermediary that consumes or transforms the body is the usual reason for the warning `Streaming response ended before any complete data was received`. The cost shows up as extra traffic, because Claude Code sends each affected request two times: the streaming attempt that came back empty and the non-streaming retry. The warning appears once per session in interactive sessions only, so one warning can stand for many doubled requests.

**Requirement 2: treat the content-type override as temporary.** Bedrock streams use `application/vnd.amazon.eventstream`, and Claude Code rejects a successful streaming response that reports another type. While the gateway is under repair, this setting suppresses the check:

```bash
export CLAUDE_CODE_DISABLE_BEDROCK_CONTENT_TYPE_GUARD=1
```

The variable hides the error and repairs nothing. With the header rewritten, Claude Code will not decode the binary body, and the requests fall back to a non-streaming path that is slower. The lasting fix is an unmodified `InvokeModelWithResponseStream` response body and `Content-Type` header.

**Requirement 3: plan certificates for every AWS call.** Model traffic is only part of what Claude Code sends on Bedrock. It also makes STS and SSO role-credential calls, performs model discovery, and runs the setup wizard's checks, and these requests rely on the same certificate configuration as its API requests. Behind a TLS-inspecting proxy or private certificate authority, when an SSL error says to set `NODE_EXTRA_CA_CERTS`, point that variable at the organization's exported CA bundle. `NODE_TLS_REJECT_UNAUTHORIZED=0` is not an acceptable substitute, since it disables validation entirely.